Tom keeps the books for a family furniture shop and is wary of any tool that can spend money. His sister, who handles orders, wants to let an AI assistant purchase postage and cover expensive deliveries, and Tom asks what stops a surprise charge from showing up on their card.

For the EasyPost plugin in Claude, two actions cost money: buying a label and adding insurance. Either one charges the payment method on the user's EasyPost account. The plugin's listing states that Claude shows the carrier, the service, and the price, and asks the user to confirm first. In practice, when his sister asks Claude to buy a label for a dresser, she should see which carrier and service it is and what it costs, and, per the listing, she is asked to approve before the purchase goes through.